A member holding the Enterprise-plan **Claude Tag Admin** permission can pick only two values for how Claude behaves in Slack channels that include guests: **Restrict** and **Channel only**. If a scope, such as a channel, should use **Full access** or return to **Inherit**, an Owner has to make that change. All of these values belong to the Claude Tag setting named **How should Claude work in channels with guests**.